How much must change in working Python tool use code to keep Claude from returning several tool calls at once? One line. Asked "What is the weather in San Francisco and New York?", `claude-opus-5-6` then issues no more than one tool call in the response. Tool definitions (`tools` below) need no edits, and neither do the other arguments. The new line is a `tool_choice` of type `auto` containing `disable_parallel_tool_use`.

```python
client = Anthropic()

response = client.messages.create(
    model="claude-opus-5-6",
    max_tokens=1024,
    tools=tools,
    tool_choice={"type": "auto", "disable_parallel_tool_use": True},  # added
    messages=[
        {"role": "user", "content": "What is the weather in San Francisco and New York?"}
    ],
)
```